Reasoning that more is always better, the founder of a grant-writing service set Claude Mythos 5.2 to its highest setting for every proposal. Drafts now arrive slowly and the bill has climbed, while reviewers notice little difference.

That highest setting is `max`, the top level of the effort parameter (`output_config.effort` in the Messages API). On Claude Mythos 5.2 and Claude Fable 5.2, `max` optimizes for capability without regard to token cost. It runs slower and costs more than `xhigh`, the level below it, often for only a small gain.

For these two models, `max` should be reserved for two cases: measuring the model's ceiling, and the rare task where time and tokens don't matter. The recommended starting point is `high`, so the founder can switch everyday drafts to `output_config={"effort": "high"}` in Python and keep `max` for an occasional benchmark run.